**I've led platform teams for years, and I heard Base44 deliberately kept its architecture dull for the sake of its AI coding tool. Is that accurate?**

That matches how the Code w/ Claude 2026 session on Base44 is described. The session, "From one person to 80: Scaling a hypergrowth engineering org with Claude Code," names the principle "elegant simplicity." Its description says this principle kept Base44's architecture "intentionally boring," and it gives the reason: so that Claude Code could keep up at every step. Those steps span the company's growth from one engineer through its acquisition by Wix and the arrival of many new engineers. The talk covers this principle alongside the patterns Base44 used at each phase.